Existing Console Admin API keys stop working with the beta Safety Cases API on Claude Platform when their organization joins a parent organization. Any key created before the join loses its access, and requests made with it to list the Safety Cases that Anthropic sends come back with status 403. The remedy is to create another Console Admin API key after the join and switch the organization's tools over to it.